Two kinds of input feed the weekday brief in the daily-brief quickstart for Claude Managed Agents, and each comes with a condition. Slack channels are listed by ID, and the bot has to be a member of every channel listed. For GitHub repositories, the agent looks at open pull requests on which the reader (the person the brief is for) is either a requested reviewer or the author. Both lists belong under the Sources heading of the example preferences file in anthropics/claude-quickstarts.